Priya is building a research assistant that searches the web and crunches results in Python over many API calls. She worries that whatever Claude set up in the sandbox during one call will be gone in the next, and she has considered pasting intermediate data back into the prompt herself.

The Claude Messages API offers a simpler route when the loop uses the code execution server tool. A response can include a `container`, the sandbox where the code ran. Passing its ID on the next request lets state survive across turns. In the Anthropic Python SDK, the Claude Cookbook's agentic search harness does this after every response, where `request` is the dictionary of arguments reused for each call:

```python
with client.beta.messages.stream(**request) as stream:
    response = stream.get_final_message()

if getattr(response, "container", None) is not None:
    request["container"] = response.container.id
```

The `getattr` check leaves the request unchanged when a response carries no container.